**I'm new to making GIFs in Python. How would I get a logo to slowly appear and then disappear using the slack-gif-creator skill?**

You want a fade, and Anthropic's slack-gif-creator skill gives two ways to make one. The first is to create an RGBA image and adjust its alpha channel, the channel that controls transparency. The second is to mix two images with PIL:

```python
Image.blend(image1, image2, alpha)
```

Whichever method you pick, the direction of the alpha change decides the effect. Taking alpha from 0 to 1 fades the logo in, and taking it from 1 to 0 fades it out. For a logo that appears and then vanishes, run the first ramp and then the second.